A repair shop's programmer is writing a Windows support app in which a technician may ask to steer a customer's camera or control a shared screen, and calls may be recorded to the cloud. He wants to find where those requests show up.

In the Zoom Video SDK, they arrive through `IZoomVideoSDKDelegate`, the event callback class, and each passes a handler object. The Windows reference in the Zoom plugin for Claude (anthropics/knowledge-work-plugins) shows `onCloudRecordingStatus` passing an `IZoomVideoSDKRecordingConsentHandler*`, `onCameraControlRequestReceived` passing an `IZoomVideoSDKCameraControlRequestHandler*`, and `onRemoteControlRequestReceived` passing an `IZoomVideoSDKRemoteControlRequestHandler*`.

Outcomes come through related status callbacks: `onUserRecordingConsent` when a user gives recording consent, `onRemoteControlStatus` when remote control status changes, `onRemoteControlServiceInstallResult` for the service install result, and this one for a camera request:

```cpp
void onCameraControlRequestResult(IZoomVideoSDKUser* user, bool isApproved) override {
    // Called when camera control request result
}
```